**Alias, pinned snapshot or model ID: where to learn how each works**

During a code review, an engineer sees `global.anthropic.claude-mythos-5-1` in one service and `claude-mythos-5-1` in another. Both strings are model IDs for Claude Mythos 5.1, a model restricted to verified organizations: the first is for Amazon Bedrock (bedrock-runtime) and the second is for the Claude API. To go further and learn how model IDs, aliases and pinned snapshots work, the engineer can turn to the Claude Platform page devoted to those three concepts, "Model IDs and versioning" (https://platform.claude.com/docs/en/about-claude/models/model-ids-and-versions).